**Why does Claude caption the image when it asks for approval in QuickDesign? I can see it myself.**

The caption tells you how Claude read the image. After every banana edit (an image edit made with Nano Banana) that is destined for Seedance video generation, the QuickDesign skill has Claude pause, surface the image and write one short caption describing what it sees. The skill's example is "mom standing center, phone in selfie pose, mural behind". With that line next to the picture, you can verify that the edit matches your intent without having to re-derive Claude's interpretation on your own. The caption accompanies the image and doesn't replace it.